**Q: My task has several stages, but a colleague says I should try writing them all into one prompt before building a multi-step pipeline. Is that consistent with what Anthropic recommends?**

Your colleague's advice matches Anthropic's. In its March 2026 article on workflow patterns for AI agents, the tip for sequential workflows, where stages run in a fixed order, is to first try the pipeline as a single agent with the steps just part of the prompt. If the result is good enough, the problem is solved without additional complexity. Anthropic says to split into a multi-step workflow only when a single agent can't handle the task reliably.